A general counsel skims dozens of documents a day and wants the vital signs of a lawsuit at the top of the page, including whether the conflicts check is finished.

The briefing template of the `matter-briefing` skill, in the litigation-legal plugin of Anthropic's claude-for-legal repository, opens with a work-product header that differs by role according to the plugin config. After the matter name and date come six fields:

```markdown
**Status:** [status / stage]
**Risk:** [rating] ([severity] × [likelihood])
**Materiality:** [category]
**Outside counsel:** [firm — lead]
**Last updated:** [date] [flag ⚠️ STALE if >30d]
**Conflicts:** [status — flag ⚠️ if `pending` or `not-run`]
```

The risk rating is shown with its two components, severity and likelihood. The last line answers her question directly, because a conflicts status of `pending` or `not-run` carries a warning flag.